At eight in the morning, a staff attorney at a hotel group faces a full inbox and a crowded calendar. Before the first call, he wants to know which items actually touch legal work.

The Legal plugin for Claude offers this through its brief skill, run with:

```
/brief
```

The command generates contextual briefings for legal work in three kinds: a daily brief, topic research or incident response. The daily brief suits his morning, because one stated use of the skill is a start-of-day scan of legal-relevant items across sources such as email and calendar. Later in the week, the same command could give him a briefing on a topic he has to research, or one for responding to an incident.

The plugin's listing says that all outputs should be reviewed by licensed attorneys, so he checks a briefing before relying on it.